**My test profile passed and my samplesheet is ready. What does the real command look like?**

The nextflow-development skill, from the bio-research plugin in Anthropic's knowledge-work-plugins repository, runs an nf-core pipeline on real data with this command:

```bash
nextflow run nf-core/<pipeline> \
    -r <version> \
    -profile docker \
    --input samplesheet.csv \
    --outdir results \
    --genome <genome> \
    -resume
```

Three placeholders need filling in. `<pipeline>` is rnaseq, sarek or atacseq, `<version>` is the release of that pipeline (3.22.2, 3.7.1 and 2.1.2 respectively in the skill), and `<genome>` is the reference genome you confirmed. The command reads its input from `samplesheet.csv` and writes its output to the `results` directory.